**An app cap, an organization limit and a balance share one error**

A linked customer's requests can stop because they hit the cap set for your app, because their organization reached its monthly spend limit, or because their credit is gone. In Claude Platform OAuth linked billing (beta), the Claude API response doesn't distinguish these, so each one needs a look. Someone holding the customer's Admin or Billing role can set or raise the cap at platform.claude.com/keys/linked-platforms, lift the limit at platform.claude.com/spending/spend-limits, or purchase credits at platform.claude.com/spending/billing. All three causes surface as `402 linked_organization_spend_limit_reached`.